A null-content `compaction` block is how the Claude Messages API reports that threshold compaction wrote no summary. Threshold compaction (edit `compact_20260112`, beta `compact-2026-01-12`) normally places a summary of older context in the block's `content`. When that field is `null` (`None` in Python), the API ignores the block and nothing has been compacted. The earlier turns have no summary standing in for them, so the client needs to retain its original messages.